A developer at a veterinary clinic chain hosts a Claude Enterprise MCP tunnel with Docker Compose for an appointment assistant. She has a new credential and wants to put it on the host without losing the one currently in use.

The connect token lives in `data/connect-token`, and storing a new one replaces it. So she first makes sure her secrets manager holds the old token, and keeps it there until it's revoked. Then, from the deployment directory, she runs:

```bash
(
  sudo -v && printf 'Connect token: ' && read -rs TOKEN; echo
  [ -n "$TOKEN" ] && printf %s "$TOKEN" |
    sudo install -m 0400 -o 65532 -g 65532 /dev/stdin data/connect-token &&
    sudo ls -l data/connect-token
)
```

The file gets mode `0400` with owner and group `65532`. A successful write produces a listing with the current time and a size above zero. The remaining steps run in this same shell.